Running a shell command and editing a file are different actions in Claude's sandbox, and the Claude API labels their results differently. This applies to the current versions of the code execution tool, meaning `code_execution_20250825` or later. When Claude performs a file operation, the response type is one of several that match `text_editor_code_execution_*_result`, where the asterisk stands for the part that varies. When Claude runs a Bash command, the response type is `bash_code_execution_result`.